HTTP 403 and HTTP 400 separate two failure causes for a linked Claude Console organization with Enterprise Frontier Safeguards whose parent organization has the Compliance API off. Both come from unavailable endpoints such as users, groups, roles, chats, files, and projects. The 403 is returned to a Console Admin API key, a key type that cannot carry the scopes those endpoints need. The 400, "Compliance API not enabled", is returned to a key that does hold the right scopes.